Pointing Anthropic's verifier at another organization's saved checkpoint produces a verification failure on the beta Access Transparency transparency log, because the file's origin will not match yours. This origin rule covers both flags that accept checkpoint files in `axt-verify`, `--from` and `--from-trusted`. A file passed through `--from` also fails when the ECDSA key compiled into your release cannot verify its signature. Either problem results in exit status `1`.